**A commit message Skill built on the examples pattern**

The examples pattern, which places input/output pairs in an Agent Skill on Claude Platform, can be seen in a Skill that generates commit messages. It gives several pairs and ends with a one-line style rule. The first of three pairs and the closing rule look like this:

````markdown
**Example 1:**
Input: Added user authentication with JWT tokens
Output:
```
feat(auth): implement JWT-based authentication

Add login endpoint and token validation middleware
```

Follow this style: type(scope): brief description, then detailed explanation.
````

The remaining pairs cover a bug fix and a dependency update with refactoring.